**ClickHouse connector for Claude: anything for backups?**

There is. Monitoring service backups in ClickHouse Cloud is one of the listed uses of the ClickHouse connector for Claude, and three of its tools deal with backups:

- `list_service_backups`
- `get_service_backup_details`
- `get_service_backup_configuration`

As the names indicate, the first concerns the list of a service's backups, the second the details of a backup, and the third a service's backup configuration. The Claude marketplace listing describes this capability as monitoring, and you use it by asking Claude about the backups in natural conversation.